**Getting review comments fixed by Claude**

To bring a PR that Claude opened to the point where it is green and needs only a code owner's approval, teams build a custom slash command that gathers unresolved review comments and failing checks, addresses them and pushes fixes. For a single comment, a reviewer or author tags @claude, and the thread keeps a record of the request and the resulting change; that works through the claude-code-action. The managed Code Review service behaves differently, treating the comment `@claude review` as a request for a fresh review. Anthropic's AI-native SDLC playbook (August 21, 2026) describes all three.